# Code review: collecting an MCP task result from a script

A teammate started a build in Claude Code as an MCP task, a long job that the MCP server runs itself, and proposed fetching the outcome with this line:

```bash
claude --continue -p "Report the result of the build task"
```

**Comment 1: a one-shot resume doesn't follow the task.** Resuming in a one-shot `claude -p "<prompt>"` run leaves the task untracked, and adding `--fork-session` or opening a new session has the same effect. Attach to the session that has the task, or resume it interactively or with `--input-format stream-json`.

**Comment 2: starting tasks from a script takes specific settings.** A non-interactive call can become a task only in an Agent SDK session or a `claude -p` run that reads stream-json input. The relevant parts of the command are:

```bash
CLAUDE_AUTO_BACKGROUND_TASKS=1 claude -p --input-format stream-json
```

Confirm also that `CLAUDE_CODE_DISABLE_MCP_TASK_BACKGROUND` isn't `1` and `CLAUDE_CODE_MCP_AUTO_BACKGROUND_MS` isn't `0`. The script must hold the session's input open until the task ends to receive the result.

**Comment 3: questions lead to cancellation.** If the task asks for input during a `claude -p` run or Agent SDK session, Claude Code asks the server to cancel it. Your `Elicitation` hooks don't run, and the SDK's `onElicitation` callback isn't called.

**Comment 4: check the environment.** MCP tasks depend on Anthropic enabling them for the session type, which is the case for terminal CLI, Agent SDK and GitHub Actions on v2.1.304 or later. With feature-flag fetching off, for example on Amazon Bedrock or when telemetry is turned off, tasks require an interactive terminal session on v2.1.317 or later, which rules out starting them from a script.